**Do I need a special header for `advisor_20260301`?**

*Also, which platforms have it?*

Yes. The advisor tool, which lets a lower-cost executor model consult a higher-intelligence advisor model mid-generation, is in beta, so include the beta header `advisor-tool-2026-03-01` in your requests. With the Python SDK you call `client.beta.messages.create` and pass the header value like this:

```python
betas=["advisor-tool-2026-03-01"]
```

Three platforms offer the tool, each with beta status: the Claude API, Claude Platform on AWS, and Claude Models on Google Cloud (Anthropic managed). Don't confuse the two dated strings. `advisor_20260301` is the tool's `type` in the `tools` array, and `advisor-tool-2026-03-01` is the beta header value.